Token use dropped nicely after a museum's developer turned on a feature that clears old tool outputs for her exhibit-labelling agent. She concluded that the session could now run indefinitely, and was surprised that a long run still approached the ceiling on pictures per request.

The feature is tool result clearing on the Claude API. In a loop built on the computer use tool, it saves tokens and does not invalidate thinking, which makes it useful on models with preserved thinking, where removing screenshots would invalidate later thinking blocks. It does not help with the API's limits on image count and request size, because cleared screenshots are still counted toward both.

She can keep clearing for the token savings and add a second measure for the limits: on-demand compaction (beta) on a model with preserved thinking, or pruning older screenshots on other models.